Compaction is the process Claude Code uses when a session nears the end of its context window, the body of material the model can see at once. The task in progress is automatically summarized into a smaller description, and the model continues the work in a new context window. Anthropic's April 15, 2026 guide on session management explains that this is needed because context windows are a hard cutoff. Users can also trigger compaction themselves.